**`deletion_not_allowed` in Delete Code Artifact**

`deletion_not_allowed` is the error code that accompanies a 403 from the Claude Compliance API's Delete Code Artifact endpoint, `DELETE /v1/compliance/apps/code/artifacts/{artifact_id}`. The endpoint returns it in place of a 404 when the server cannot delete in every organization that the API key reaches. The 404 it replaces is the one for Code Artifacts that don't exist, belong to another parent organization, or were already deleted.